An engineer building an invoice-matching agent plans to ask two senior accountants to pick fifty old cases and export them for testing. The accountants are already stretched thin.

Anthropic's forward deployed engineers, in their December 2026 playbook "How Anthropic's engineers turn ideas into AI agents," recommend a different starting point for eval data: a snapshot of every production system the agent reads, covering all cases in a period, rather than past cases that subject matter experts (SMEs) pick and export by hand. They give several reasons. The team avoids hillclimbing (iteratively refining the agent's instructions against the evals) on offline data and then reworking the agent once it meets live data. Setting up the production environment happens before the build rather than after it. The accountants' time also goes to reviewing outputs and marking mistakes instead of crafting test cases.